**The advisor tool's built-in description**

The advisor tool (`advisor_20260301`, beta in the Claude Messages API) ships with its own description. That text nudges the executor, the faster model doing the task, to call the higher-intelligence advisor model at two moments: near the start of a complex task and whenever it hits difficulty. For research tasks, this default typically suffices without additional prompting. Coding tasks are the case for which Anthropic suggests extra system prompt text.